**Q: My monitoring script calls `GET /v1/environments/{id}/work` for a self-hosted sandbox on Claude Platform on AWS and it doesn't work. Did I break the environment?**

That call isn't expected to work there. The list endpoint `GET /v1/environments/{id}/work` is not supported on Claude Platform on AWS, although the other work endpoints are fine.

Self-hosted sandboxes are in beta on that platform and have two more restrictions. First, Console environment keys don't work, so the worker authenticates either with IAM/SigV4 or with an AWS-Console API key plus `AnthropicSelfHostedEnvironmentAccess`. Second, sessions running on self-hosted environments cannot attach memory stores.